A technical writer has been rewriting confusing Model Context Protocol (MCP) guides and answering newcomers' questions. She has started teaching herself to program in the evenings, believing that only people who ship code can move up in the project.

She does not need to switch crafts to advance. SEP-2148, "MCP Contributor Ladder", created on 2026-01-15, defined the project's roles and advancement criteria, and one of its guiding principles is Multiple Growth Pathways. Under that principle, code, specification work, documentation and community building all lead to advancement. Her guides count as documentation, and her help for newcomers is community work.

The ladder's Earned Trust principle still applies on every pathway: advancement rests on meaningful contributions, good judgment and sustained engagement. SEP-2148 has Final status and is preserved as a historical record of the accepted design, so later changes are absent from it.